**What 3-4 sentences should tell Claude about a tool**

Three or four sentences is the length a developer should aim for when explaining a tool to Claude on Amazon Bedrock. Within that space the text states the tool's function, the situations that call for it, and the data that comes back. A weather tool, for instance, would mention that it returns temperature, conditions and humidity. Text that meets these points is a good tool description.